Pressing Esc twice in Claude Code brings up a menu where you choose a point in the conversation to return to, and typing `/rewind` opens the same thing. It is useful when Claude has gone down the wrong path, because going back also reverts the file changes Claude made after that point. Claude Code calls this the rewind menu.